Should a support agent mirror a customer's mood or stay steady no matter how the customer sounds? In the customer-support breakout of Anthropic's agent-sdk-workshop repository, the system prompt can be written either way. The instruction "always professional regardless of customer tone" asks for steadiness, while "Match the customer's energy" asks for mirroring. The breakout calls this experiment tone calibration and lists it among the system-prompt settings to tune.